**Is there a separate admin client class or package I need for the Claude Admin API?**

The ordinary SDK client already exposes the Admin API, under an organization namespace. In Python it is `client.organization`. C# and Go spell it `client.Organization`, Java and Rust use `client.organization()`, and PHP uses `$client->organization`. The `ant` CLI groups the same endpoints under `ant organization`.

This Python call hits the organization info endpoint and gives back the organization's `id` and `name`:

```python
client = anthropic.Anthropic()

organization = client.organization.retrieve()

print(f"id: {organization.id}")
print(f"name: {organization.name}")
```

The default client takes an Admin API key from `ANTHROPIC_API_KEY` or an access token from `ANTHROPIC_AUTH_TOKEN`.